**Tool calls closed together after the agent was stopped**

Several outstanding tool calls in a Claude Managed Agents (beta) session can close after you halt the agent, and async tools explain why. In such a session the calls originate in scripts that the agent authored. Halting the agent also terminates any script still unfinished on the affected threads, and each terminated script's calls are closed with it. The effect applies to the threads that the stop reaches. The event responsible is `user.interrupt`.